Users act on what they are told about their own systems, so a wrong claim about installed connectors has consequences. A Claude for Manufacturing skill that only searched the public MCP registry therefore reports exactly that search. Claiming to have looked at the user's connector directory, or counting the connectors installed on the account, is permitted only when the same run queried the account's own listing. The plugin's `command-center.md` file states the rule as "Say what was actually checked, by the call that checked it."